**I thought the Claude apps gateway read group membership once at sign-in. Why do developers lose their team's upstream partway through a session?**

Groups are read again at every token refresh. If your identity provider (IdP) leaves groups out of a refresh, the developer has no groups from that point, and the outcome depends on `gateway.yaml`. With `oidc.allowed_groups` set, the session ends. Without it, requests move to an upstream that has no `groups` list. If every upstream has such a list, requests fail with the `400` error "you aren't in a group that can use this gateway". So check whether your IdP includes groups on refresh. Routing by upstream `groups` applies on Claude Code v2.1.314 or later on every gateway replica.